**`safeguards_storage` value `none` (Anthropic Java SDK)**

`none` is a value of `safeguards_storage`, a setting on a Workspace, and it is the value for zero data retention. The Anthropic Java SDK (anthropic-sdk-java) added it in version 3.25.0, released on 2026-12-18, so that release is the first one of the Java SDK to include this Workspace value.